`promptSuggestionEnabled` controls whether Claude Code shows prompt suggestions, the grayed-out predictions in the prompt input. It is a Boolean, `true` by default, valid in any settings file. Set it to `false`, or turn off **Prompt suggestions** in `/config`, to hide them. For one session, the environment variable `CLAUDE_CODE_ENABLE_PROMPT_SUGGESTION` takes precedence over the key. The key has no effect with telemetry off or on Amazon Bedrock, Google Cloud's Agent Platform, and Microsoft Foundry.

```json
{
  "promptSuggestionEnabled": false
}
```